**Q: I see `{"type": "tool_use", ...}` printed as text inside a chat bubble in my eval transcripts (claude-api skill, full report). That's just how tool calls look, right?**

That is a bug in the trace format. In the Transcripts tab of the full viewer, tool calls and tool results should each render as their own cards. A correct trace also shows the system prompt as a collapsible card and gives user and assistant turns distinct bubbles. Literal `tool_use` JSON, missing turns, or one giant blob of text all mean that the runner's trace writer, the code that saves each transcript, emits the wrong format. Fix the writer, rebuild the report, and click into at least two examples to confirm the rendering.